Continuing a conversation after Claude has called a tool takes a second Claude Messages API request that carries more than the tool's output. It replays three turns: the user's question, such as "What is the weather in Paris?"; Claude's assistant reply, including both its `text` block and the `tool_use` block that made the call; and a new user turn whose `tool_result` block supplies the output. These turns go into `messages` in exactly that sequence, and the tool definitions from the first request are sent again in `tools`.